**`MessageCreateParams`**

`MessageCreateParams` is the object that describes a message request in the Anthropic C# SDK. In a basic request it holds `MaxTokens`, the `Messages` list and the `Model`. The code imports the `Anthropic` and `Anthropic.Models.Messages` namespaces, creates an `AnthropicClient`, and hands the object to `client.Messages.Create`, which is awaited to get the Claude API's response:

```csharp
using Anthropic;
using Anthropic.Models.Messages;

AnthropicClient client = new();

MessageCreateParams parameters = new()
{
    MaxTokens = 1024,
    Messages = [new UserMessageParam { Content = "Hello, Claude" }],
    Model = Model.ClaudeOpus5_6,
};

var message = await client.Messages.Create(parameters);
```